**The `MCPClient(apiKey: String)` class in Kotlin**

`MCPClient(apiKey: String)` is the basic class of the Kotlin client in the Model Context Protocol (MCP) "Build an MCP client" tutorial, and it holds two client objects. Its `anthropic` property calls Claude through the Anthropic Java SDK and is built with `AnthropicOkHttpClient.builder()`, using the key passed to the constructor. Its `mcp` property is a `Client` from the MCP Kotlin SDK, whose `clientInfo` gives the name `mcp-client-cli` and the version `1.0.0`.

```kotlin
private val anthropic = AnthropicOkHttpClient.builder()
    .apiKey(apiKey)
    .build()

private val mcp: Client = Client(
    clientInfo = Implementation(name = "mcp-client-cli", version = "1.0.0")
)
```